The `aws-sigv4-suite` fixtures in anthropics/sandbox-runtime, the repository of Anthropic Sandbox Runtime (srt), sign every test vector with identical inputs. The credentials are the fixed example pair from the official AWS Signature Version 4 test suite, `AKIDEXAMPLE` / `wJalrXUtnFEMI/K7MDENG+bPxRfiCYEXAMPLEKEY`. The region is always `us-east-1`, the service name is the literal value `service`, and the date is `20150830T123600Z`. No vector in the directory uses different values for these settings.